A vault in Claude Managed Agents holds credentials, and the secrets stored in it are write-only. It is created with `POST /v1/vaults` and a `display_name`. Credentials are added with `POST /v1/vaults/$VAULT_ID/credentials`, and the vault is put to use by passing `vault_ids` when a session or deployment is created. Below, `BASE` is `https://api.anthropic.com/v1`, `H` is an array of the API's request headers, and `cred.json` holds the credential body.

```bash
VAULT_ID=$(curl -sS "$BASE/vaults" "${H[@]}" -d '{"display_name":"<founder name>"}' | jq -r .id)
curl -sS "$BASE/vaults/$VAULT_ID/credentials" "${H[@]}" -d @cred.json
```